# Decision guide: reading `Couldn't send feedback` in Claude Code

After you submit a report from the `/feedback`, `/bug`, or `/share` dialog, Claude Code expects a confirmation from the feedback service. Without one, it prints a message that starts `Couldn't send feedback`, and you should count the report as undelivered. The text that comes next tells you which action to take.

| What follows the opening words | What it means | Next step |
| :- | :- | :- |
| `: not signed in. Run /login, then retry.` | You aren't signed in | Run `/login`, then send again |
| `: Feedback has not been enabled for your organization.` | The organization refuses feedback | Expect `/feedback` to be affected, as described below |
| `: Feedback collection is not available for organizations with custom data retention policies.` | The organization refuses feedback | Same as the row above |
| `: the sign-in this session uses is not allowed to send feedback` | The credentials were refused | Run `/status` |
| `: the server did not accept the credentials this session uses` | The credentials were refused | Run `/status` |
| `(request timed out)` or `(couldn't reach the service)` | The send timed out or never reached the service | Send again |
| `(server returned <status>)` | The service answered with that response code | File on GitHub if it keeps failing |

After an organization's refusal, `/feedback` can answer for seven days that your organization's policy has disabled it.

`/status`, entered at the Claude Code prompt, shows which login, token, or API key the session is sending.

Resending after a timeout takes no retyping, because the dialog holds on to your text. Check your network connection if other requests fail too.

A status can carry the service's own message when it sent one, as in `(server returned 403: Access Forbidden)`.

The GitHub fallback is github.com/anthropics/claude-code/issues. Those issues are public, so omit code, transcripts, and anything else confidential.